`resp.ToParam()` in the Anthropic Go SDK turns a `Message`, the response returned by `client.Messages.New`, into a `MessageParam`, the type stored in the conversation history. One call does the whole conversion. In a manual tool loop, where your code runs Claude's tool calls, append its result to the history first and process the tool calls afterward.

```go
messages = append(messages, resp.ToParam())
```